# Decision guide: purging a file from a repository-synced plugin in Claude

In a Claude Team or Enterprise organization, plugins for claude.ai and Cowork can sync from a repository through a marketplace, whose `marketplace.json` holds an entry for each plugin. Because all versions of a plugin are retained, a fixed version leaves an unwanted file in the history. Removing it from every version means deleting the plugin and adding it back. If the file held a password or key, change that credential first, as copies may already exist.

The method depends on one question: does the marketplace contain other plugins?

| Situation | What to do |
| :- | :- |
| The marketplace has other plugins | Take the plugin's entry out of `marketplace.json` and sync the marketplace. Confirm that the plugin no longer appears on the **Inventory** tab or the **Plugins** page. Put the fixed plugin back in `marketplace.json`, sync a second time, and check its availability and any group settings. |
| It is the marketplace's only plugin | Removing the entry deletes nothing here. In **Organization settings**, open the marketplace's menu under **Marketplaces** and use the delete option, such as **Delete source**. Connect the fixed repository, then set availability again. |

**Is Delete source suitable for a temporary takedown?** No. It permanently deletes every plugin in the marketplace for all members. To hide a broken synced plugin while someone repairs the repository, set its availability to **Not available** instead.

**Is the plugin nested?** When its folder is or was inside another plugin's folder, that outer plugin's versions include the inner files. Delete and re-add the outer plugin after finishing with the inner one.